**We run a nightly job that reads installation settings for all our Plugins. I assumed this endpoint has its own request allowance per key. How fast can we go?**

The allowance is neither per key nor per endpoint. List Plugin Installation Settings (`GET /v1/organizations/plugins/{plugin_id}/installation_settings`), part of the Plugins API for Claude Enterprise organizations, is limited to 300 requests per minute for the organization in which the key was created. When the key has no organization of its own, the limit is counted for the parent organization. All Plugins API `GET` requests and validation requests share those 300 requests per minute, so other Plugins API reads that count against the same organization reduce what is left for your nightly job.